A game studio's community agent can post announcements, and a moderator wants to approve each post before it goes out. The developer needs to spot which calls want a human decision without freezing the rest of the conversation.

With async tools in Claude Managed Agents (beta, header `managed-agents-2026-04-01`), the agent keeps working while tool calls are open, and the call's own event carries the signal. The field is `evaluated_permission`, spelled `evaluatedPermission` in the Java and PHP SDKs and `EvaluatedPermission` in C# and Go. A value of `ask` means that the call needs review. It can appear on three event types:

* `agent.tool_use`
* `agent.mcp_tool_use`
* `agent.custom_tool_use`

On seeing `ask`, the studio's client shows the call to the moderator and keeps reading the event stream. Once the moderator decides, the client sends a `user.tool_confirmation` event with the decision.